Reusing a container that has Agent Skills means sending two things on the later Messages API request: the same skills as before and the container's id. The id alone is not the right shape for this case. A response can also lack a container, which leaves its id as `""`, so the id is set conditionally. The Anthropic Go SDK holds both values in `anthropic.ContainerParams`, under `OfContainers`:

```go
container := &anthropic.ContainerParams{Skills: skills}
if response.Container.ID != "" {
    container.ID = anthropic.String(response.Container.ID)
}
next.Container = anthropic.MessageCreateParamsContainerUnion{OfContainers: container}
```